Creating a post and scheduling it for TikTok, YouTube, LinkedIn, Instagram or Facebook can be done from Claude through a plugin built for agencies and community managers. The tool names `get_post_status`, `create_post` and `delete_post` all belong to that plugin. It is Abency, whose Claude marketplace listing presents social media publishing on those five platforms as one of its capabilities.